**Q: Install steps for Anthropic's Marketing plugin?**

It takes two commands, run in this order:

```bash
claude plugin marketplace add anthropics/knowledge-work-plugins
claude plugin install marketing@knowledge-work-plugins
```

The first line adds Anthropic's GitHub repository anthropics/knowledge-work-plugins as a plugin marketplace. The second installs the Marketing plugin from it, using the identifier `marketing@knowledge-work-plugins`, where `marketing` is the plugin's name and `knowledge-work-plugins` is the marketplace it comes from. The plugin is primarily designed for Cowork, Anthropic's agentic desktop application, and it also works in Claude Code.